# How to set up a contract-review agent with dynamic workflows (Python)

This procedure uses the Python SDK with Claude Managed Agents (beta, header `managed-agents-2026-04-01`). A dynamic workflow is a program the agent writes to run many agents in the background. The `multiagent_20261001` type that provides it is unavailable on Amazon Bedrock.

**1. Create the agent.** Set the `multiagent` type to `"multiagent_20261001"` and enable `workflows`.

```python
agent = client.beta.agents.create(
    name="Contract Reviewer",
    model="claude-opus-5-6",
    system="You review contracts. When you're asked to review more than a few contracts, start a workflow run that reads them in parallel and combines the findings. Review one or two contracts yourself, without a run.",
    tools=[
        {
            "type": "agent_toolset_20260401",
            "configs": [
                {"name": "web_search", "enabled": False},
                {"name": "web_fetch", "enabled": False},
            ],
        },
    ],
    multiagent={"type": "multiagent_20261001", "workflows": {"type": "enabled"}},
)
```

The two `configs` entries switch off web search and web fetch, since contract review has no use for the web.

**2. Decide about delegation.** This type also enables subagents by default. Add `"subagents": {"type": "disabled"}` to the block if you want workflows alone.

**3. Choose a budget before the session exists.** A session budget caps spending for the whole session, workflow runs included. Set it when you create the session, because an existing session can't be given one. The amount is in cents, so "500" means $5. Runs pause when the session hits the cap. Raising or removing the budget resumes them, except for runs that an interrupt also paused.

**4. Describe the work.** Send a `user.message`. You make no further call to launch a run: the agent determines from your message and its system prompt whether and when to start one. Your permission policies cover the tool calls made by agents in the run, and they don't apply to the start itself.